**I assumed Claude's smart reports were just a spend breakdown. Is cost all they show?**

No, cost is one of four things they cover. Smart reports, which Anthropic announced in beta for Claude Enterprise plans on September 10, 2026, describe the work getting done with Claude, what it costs, where sessions run into friction, and which repeated patterns are worth packaging as shared skills. An admin reading one therefore sees the spending alongside the work behind it, the points where sessions hit friction, and the recurring patterns that are candidates for a shared skill. The admin can also supply questions for the report to answer when setting it up.